On a HIPAA-ready Enterprise plan, an administrator in claude.ai cannot grant **Can view** or **Can manage** for the Security posture page, because the place where those settings live is unavailable. That place is the **Security posture** row of the **Admin permissions** tab for custom roles. In any organization whose custom roles are missing this row, a member reaches the page only as an **Owner**, as a **Primary owner**, or through a custom role with **Owner access**.